Cowork and claude.ai do not load the same set of plugin components that Claude Code loads. Components are the parts a plugin is built from, such as skills, agents, hooks and MCP servers. An author whose plugin is used on claude.ai or in Cowork should check which components are supported on those surfaces, because the set that loads in a Claude Code session is not the set those users get.